**Q: Letting Claude create ad campaigns makes me nervous. What stops the Supermetrics connector from launching something nobody signed off on?**

Supermetrics designed guardrails for its Claude connector up front instead of patching them in after testing, according to Anthropic's case study. Campaigns are created in a paused state, not live, so a human has to actively choose to send them to market. Customers can set approval levels for each account, and an approval page lays out each change so stakeholders can approve or reject it. Founder and co-CEO Mikael Thuneberg stated the principle behind these choices: "The system should never take an action that could surprise the user."